A reader of the report on speeding up a Claude API workload may find a short explanation next to one of its criteria, such as the test for a difference in seconds. That note marks a criterion revised after it was first set down. Revisions are permitted, provided the reason is recorded right beside the revised item in the report file. This is how a measured latency search, which weighs many latency changes on an eval, treats a decision rule changed later.